A spreadsheet of Claude API token counts copied only from the top level of each response's usage data is the wrong basis for requests in which the server ran an extra step, such as compaction. The tokens of that step are listed separately, and the correct total for the request comes from summing the listed items. Where a response carries this itemization, it appears under `usage.iterations`.